The legal-response skill in Anthropic's Legal Productivity Plugin says response templates should be organized by category and maintained in the team's local settings. Each template should include eight parts: category (the type of inquiry addressed), template name, use case (when it is appropriate), escalation triggers (when it should not be used), required variables, template body (response text with variable placeholders), follow-up actions after sending, and last reviewed date (when it was last verified for accuracy).